Who writes the summary when a Claude API conversation gets very long? An application does not have to build its own summarizer if it uses a supported model (Fable / Mythos 5/5.1/5.2, Opus 4.6+ or Sonnet 4.6+), because the server can condense the earlier context automatically. The result arrives inside the response as a special block, and every subsequent request must pass that block back. The block's type is `compaction`, and the feature that produces it is called compaction. It is in beta, so a TypeScript program reaches it through `client.beta.messages.create`.